Claude for Excel can build best/base/worst scenarios around the range of an assumption, such as gross margin, and place them in a new Scenarios tab of the workbook. This step comes once the user has signed off on the assumptions. A follow-up prompt in a post-earnings update might read: "ok keep the 43% — build me best/base/worst around the margin range in a new Scenarios tab".